A solo founder named Wen had a single sentence from a sales call, that enterprise buyers needed single sign-on, and an engineering contractor waiting for something fuller to build from.

The `/write-spec` command in Anthropic's Product Management plugin turns a problem statement or feature idea into a feature spec or structured product requirements document (PRD). The result includes user stories, requirements prioritization, success metrics and scope management. Alongside it, the plugin's `feature-spec` skill covers PRD structure, user stories, requirements categorization and acceptance criteria.

The plugin's illustrative workflow starts like this:

```
You: /write-spec
Claude: What feature or problem are you speccing out?
You: We need to add SSO support for enterprise customers
```

In that example, Claude then asks about target users, constraints and success metrics before generating a full PRD with a problem statement, user stories, requirements, success metrics and open questions.